**Done with one of my Claude Managed Agents agents. What's the Ruby call to archive it, and what comes back?**

Pass the agent's ID to `client.beta.agents.archive`. The object it returns has an `archived_at` timestamp, which you can format with `.iso8601`:

```ruby
archived = client.beta.agents.archive(agent.id)
puts "Archived at: #{archived.archived_at.iso8601}"
```

The ID is the one that `client.beta.agents.create` gave you, passed positionally, and `client` is an `Anthropic::Client` from the `anthropic` gem. The method sits in the Ruby SDK's `beta` namespace next to the other agent operations, `create` and `update`.